Rereading her notes for a conference registration importer, a developer notices that step two says "pull the email box", step four says "get the email element", and step six says "retrieve the control". All three mean the same action on the same thing.

Those notes are an Agent Skill on Claude Platform: instructions in a `SKILL.md` file that Claude reads when the task matches. A Skill should settle on one term per concept and keep it from start to finish, since consistency helps Claude parse and follow instructions.

| Always write | Do not mix in |
|---|---|
| API endpoint | URL, API route, path |
| field | box, element, control |
| extract | pull, get, retrieve |

After the edit, every step in the importer's Skill says "extract the email field", and the address that receives each registration is called the "API endpoint" wherever it appears.